**How to submit a Message Batch with the Python SDK**

A Message Batch is a group of Messages API requests that Claude processes asynchronously. This guide builds one with the `anthropic` Python package.

**1. Import the two request types.** They live in different modules. `MessageCreateParamsNonStreaming` describes a single Messages API call, and `Request` pairs those parameters with an identifier that you choose.

**2. Wrap each prompt in a `Request`.** The `custom_id` comes back on the matching result, which lets you tie each answer to its input.

**3. Pass the list to `client.messages.batches.create`.**

```python
import anthropic
from anthropic.types.message_create_params import MessageCreateParamsNonStreaming
from anthropic.types.messages.batch_create_params import Request

client = anthropic.Anthropic()

prompts = ["Summarize climate change impacts", "Explain quantum computing basics"]

message_batch = client.messages.batches.create(
    requests=[
        Request(
            custom_id=f"request-{i}",
            params=MessageCreateParamsNonStreaming(
                model="claude-opus-5-6",
                max_tokens=16000,
                messages=[{"role": "user", "content": prompt}],
            ),
        )
        for i, prompt in enumerate(prompts, start=1)
    ]
)

print(f"Batch ID: {message_batch.id}")
print(f"Status: {message_batch.processing_status}")
```

**4. Keep the ID.** The call returns a batch object, and the model's answers are fetched separately. Its `id` is what you pass when checking progress and reading results, and `processing_status` reports where the batch stands.

Two checks are worth making before you submit. The first is size: the `requests` list may contain at most 100,000 entries, and the batch may be at most 256 MB. Divide anything larger among several `create` calls. The second is parameters: if you are copying settings from an interactive code path, remove `stream`, `speed` and `fallbacks`, and make sure that `max_tokens` is not `0`, since a batched request can't set any of those. Async tools are excluded as well, which covers the wait tool and `status` on a `tool_result`.